`memory_store`, `file` and `github_repository` are resource types that a Claude Managed Agents scheduled deployment (beta) can attach, and their availability depends on the environment the deployment targets. With a self-hosted environment, `memory_store` resources can be attached, provided an SDK worker is used. The other two types, `file` and `github_repository`, need a cloud environment.